Diego, a backend engineer at a publishing company, has fetched a filled-in template from a Model Context Protocol (MCP) server and isn't sure what he is holding. He wonders whether he must compose his own conversation around it before involving Claude.

He doesn't have to. The template is an MCP prompt, which defines a set of user and assistant messages. His Python MCP client retrieves it like this, with `self.session()` returning the session with the server:

```python
async def get_prompt(self, prompt_name, args: dict[str, str]):
    result = await self.session().get_prompt(prompt_name, args)
    return result.messages
```

The value in `result.messages` forms a conversation, and that conversation can be fed directly into Claude. The arguments Diego passed in `args` have been interpolated by then. If he requests the "format" prompt for a particular document, the returned messages are the conversation he sends to Claude to get that document rewritten in Markdown format.